**`/claude-api cost-optimize` in Claude Code**

`/claude-api cost-optimize` was added in Claude Code 2.1.247 (August 26, 2026). It profiled the Claude API spend of an existing project, then worked through cost levers one measured change at a time: caching, token hygiene, batch, effort and model choice. In the same release, the `/claude-api` skill was updated to cover the Admin API, including organization members, invites, workspaces, API keys, rate limit reports, workload identity federation and CMEK.

```
/claude-api cost-optimize
```